**A pairing session on thinking settings in the Claude API**

Ines, new to the project, was reading a Python SDK call with her colleague Tomasz.

```python
response = client.messages.create(
    model="claude-sonnet-4-6",
    max_tokens=16000,
    thinking={"type": "enabled", "budget_tokens": 10000},
    messages=[{"role": "user", "content": prompt}],
)
```

**Ines:** The history shows this call on adaptive thinking last week, with `{"type": "adaptive"}` and `output_config={"effort": "high"}`. What is it using now?

**Tomasz:** Extended thinking, where `budget_tokens` fixes the thinking budget. This is what a rolled-back Claude Sonnet 4.6 request looks like. We made the switch between turns, and it cost one prompt cache miss on the next request.

**Ines:** The prompt text didn't change. Why would the cache miss?

**Tomasz:** The cached prompt includes the thinking settings. Going from adaptive thinking back to a budget changes them, and that holds for Claude Opus 4.6 as much as for Claude Sonnet 4.6.

**Ines:** So if quality drops after we upgrade to Claude Opus 5.6, we do the same thing?

**Tomasz:** No. Claude 4.7 and later models reject `"enabled"` with a 400 error, so bringing back `budget_tokens` fixes nothing on them. The rollback works on Claude Opus 4.6 and Claude Sonnet 4.6, where extended thinking is deprecated but requests with it still succeed.

**Ines:** Our Claude Haiku 4.5 job has a budget too. Was that also rolled back?

**Tomasz:** It never left. Claude Haiku 4.5 and Claude Opus 4.5 have extended thinking only, and a fixed budget is intended for models like those, which lack adaptive thinking. The job keeps `budget_tokens` until it moves to a model that has adaptive thinking. Of those two models, Claude Opus 4.5 is deprecated, so check its retirement date before you build on it.